People who move to Claude from another AI provider can carry their preferences and context with them and avoid beginning from nothing. Anthropic offers a memory import for this purpose: the user performs a single copy-paste, Claude's memory is updated, and the user continues from the point they had reached. The feature is presented at claude.com/import-memory under the title "Switch to Claude without starting over."